# Worked example: a first morning with Claude Desktop in Claude for Government

Dana's agency has set up Claude Desktop on her computer. She needs no separate Claude account, because in Claude for Government users sign in with their work account.

She opens Claude and selects **Sign in with your organization**. Claude shows a pairing code and opens her browser. There she enters her work email, selects **Continue**, and signs in the way she always does at her agency. A system-use notification follows, which she reads and acknowledges. She compares the code in the browser with the one in Claude, finds them identical, and selects **Approve**.

Back in the app, the model picker lists the models her organization gives her. Had it been empty after a successful sign-in, her next move would have been to ask her organization's owner to check her access.

The home screen shows a banner: **Pick up where you left off in Claude for Government Web**. That is the web app, where Dana had an account. Its work email address is the same one she uses in Claude Desktop, and both conditions are required for importing her old chats and projects.

A meeting is about to start, so she clicks **Skip for now**. The banner can return a few days later, whether skipped or closed, until she runs the import or has skipped it a few times. On a Claude Desktop version earlier than 2.16120.0, one skip would have hidden it permanently. When it reappears, she clicks **Start import**, which opens the **Import & export** page in **Settings**.